The Azure-hosted version of Microsoft Foundry supports compaction and preserved thinking, in beta via the Messages API, for Claude Opus 5.5, Claude Sonnet 5.6, Claude Sonnet 5.5 and Claude Haiku 5.5 only. This is the feature under which thinking in turns kept after an API-written summary can stay valid. Microsoft Foundry (hosted on Anthropic) is a separate listing with broader coverage, supporting nine models rather than four.